**Pre-filling with `content` and the assistant role (Claude 3 era)**

The `content` parameter, supplied in a message with the assistant role, was the way to pre-fill Claude's response through the Claude API. Pre-filling means that the caller provides text for Claude's response in advance. This technique was recorded in the evaluation of the Claude Cookbook's Retrieval Augmented Generation (RAG) guide, published July 2, 2024. That evaluation was written for Claude 3-era models, so the description applies to those models.